Looking up companies, campaigns, buyer personas or account information through Claude relies on retrieval tools. Company records are fetched with `get_company` or `get_companies_by_ids`; campaigns with `get_campaign`, `get_campaigns` or `get_campaign_stats`; buyer personas with `get_buyer_persona` or `get_buyer_personas`; and the account with `get_account_info`. These eight tools are among those provided by the Leadfeeder connector, which shows the companies visiting a user's website.